A developer named Tomasz is writing a C++ desktop client for a small design studio. He needs buttons that turn the designer's own microphone, camera and screen share on and off.

In the Zoom Video SDK for Linux, those actions go through helpers, which are objects obtained from the SDK object that control your own streams. The Zoom plugin's SDK architecture guide, in anthropics/knowledge-work-plugins, shows one helper each for audio, video and sharing:

```cpp
IZoomVideoSDKAudioHelper* audio = video_sdk_obj->getAudioHelper();
audio->startAudio();
audio->muteAudio(true);

IZoomVideoSDKVideoHelper* video = video_sdk_obj->getVideoHelper();
video->startVideo();
video->stopVideo();

IZoomVideoSDKShareHelper* share = video_sdk_obj->getShareHelper();
share->startShare();
share->stopShare();
```

Tomasz wires his mute button to `muteAudio(true)`, his camera buttons to `startVideo()` and `stopVideo()`, and his share buttons to `startShare()` and `stopShare()`. Helpers do not deliver other participants' media. For that, the guide uses pipes.